Coefficient SuperAgent, a data agent in the Claude marketplace, names every one of its tools with the prefix `coeff_`. Its tools for data sources and queries include these five:

```
coeff_connect_data_source
coeff_describe_data_source
coeff_list_data_sources
coeff_query
coeff_fetch
```

Its display tools, for charts, data tables and dashboards, include these four:

```
coeff_show_chart
coeff_show_data_table
coeff_list_dashboards
coeff_open_dashboard
```